**My code parses `anthropic-ratelimit-requests-reset` as a Unix timestamp and throws an error. What format is it?**

That Claude API response header holds a time in RFC 3339 format, so use a date-time parser for it. The value is the moment when your request rate limit is fully replenished. It belongs to a set of three headers about request counts. `anthropic-ratelimit-requests-limit` is the maximum number of requests allowed within any rate limit period, and `anthropic-ratelimit-requests-remaining` is how many requests you have left before being rate limited. The Claude API uses a token bucket algorithm, which refills capacity continuously up to your maximum, so the reset time marks full replenishment and not the start of a fixed interval.